`user.message` and `agent.message` events form a backup channel for output files in Claude Managed Agents (beta). When `scope_id` filtering of the Files API list is unavailable, because the SDK is older or the endpoint returns an error, the developer sends a follow-up `user.message` asking the agent to `read` each file under `/mnt/session/outputs/` and return the contents. The file bodies stream back as `agent.message` text. The method handles text files only and costs output tokens, so it serves to unblock work and is not the primary retrieval path.